**The sentinel line and the need for a deadline**

A sentinel line is a unique marker that a persistent bash session prints after each command, so the application can tell where the output ends. Applications implementing the Claude API bash tool (`bash_20250124`) use it because a pipe to a live process never reports end-of-file. If a command never completes, the sentinel never arrives and the session blocks forever. Every command therefore gets a deadline. Once it passes, the application stops the shell and everything the command started, restarts the session, and sends the timeout message to Claude as a `tool_result` with `is_error` set to `true`.